**We'd like to use Zoom's AI meeting summaries and the AI question feature from our Windows Meeting SDK app. Which objects give us access?**

Both sit under AI Companion. In the Zoom Windows Meeting SDK, you begin at `IMeetingService` and call `GetMeetingAICompanionController()` to reach the AI Companion controller. Two further getters branch from that controller. `GetMeetingAICompanionSmartSummaryHelper()` returns the helper for AI Smart Summary, and `GetMeetingAICompanionQueryHelper()` returns the helper for AI Query. Each feature is therefore two calls away from the meeting service, as mapped in the singleton-hierarchy guide of the Zoom plugin in Anthropic's knowledge-work-plugins repository.